To see only the background sessions that are waiting on you in Claude Code agent view, begin the input at the bottom of the screen with `s:blocked`. It is one value of the state filter, `s:<state>`, which also matches states like `s:working` and group headers, so the `Ready for review` group comes up with `s:ready`. If the question is which sessions a particular agent is running, the filter to use is `a:<name>`. Both take effect while you type, provided the input starts with the filter. Agent view is in research preview and opens with `claude agents`.